# Code review: a tool runner for a self-hosted Managed Agents environment

This Python handler serves a Claude Managed Agents session (Claude API beta) on a `self_hosted` environment with `async_tools` enabled. On such environments the client, not the server, executes sandbox-routed tools and reports with `user.tool_result`, an event that is valid nowhere else. The helpers `lookup`, `run_tool`, `ask_operator` and `send` are the application's own; `send` posts one event to `/v1/sessions/{session_id}/events`.

```python
def handle(event):
    if event["type"] == "session.status_idle":
        for event_id in event["stop_reason"]["event_ids"]:
            run_tool(lookup(event_id))
            send({"type": "user.tool_result", "tool_use_id": event_id})
```

**Wrong trigger.** The last `session.status_idle` event's `stop_reason.event_ids` is one place to find the `tool_use_id` (1 to 128 characters), but a session with `async_tools` enabled may never go idle. Watch for `agent.tool_use` events instead of session status.

**No permission check.** A call should run only if its `evaluated_permission` is `allow`, or after a `user.tool_confirmation` allows it. An `ask` should be answered as soon as the event arrives, because an idle event listing that id can come much later, or never.

**Output discarded.** Like `user.custom_tool_result`, this event takes an optional `content` array (text, image, document or search result blocks) and an optional `is_error` boolean for failed executions.

```python
def handle(event):
    if event["type"] != "agent.tool_use":
        return
    permission = event["evaluated_permission"]
    if permission == "ask":
        permission = ask_operator(event)  # "allow" or "deny"
        send({"type": "user.tool_confirmation",
              "tool_use_id": event["id"], "result": permission})
    if permission == "allow":
        output, failed = run_tool(event)
        send({"type": "user.tool_result", "tool_use_id": event["id"],
              "content": [{"type": "text", "text": output}],
              "is_error": failed})
```